A technical writer hand-edits a Claude Code configuration file, and afterward the tool complains about broken JSON. The file is long, and she doesn't want to hunt for a missing comma by eye. She also remembers the built-in health check sitting quiet for a while, which left her unsure it was doing anything.

Claude Code 2.1.326 improved both. The error for a settings file or a `.mcp.json` file with broken JSON now gives the line and column, so she can go straight to that position in her editor and repair it.

The health check is this command:

```
/doctor
```

As of 2.1.326, `/doctor` shares findings as it works instead of staying silent until the full report, so she can start reading results before it finishes.